A small always-on server exists for one reason at a regional newspaper: its cron job wakes up before dawn and starts a Claude Managed Agents session that assembles the morning events calendar. The paper reaches Claude through Claude Platform on AWS, and its developer had set aside scheduled deployments, the Managed Agents scheduling feature, after finding they were not offered there at the time.

That changed on October 14, 2026, when Claude Managed Agents scheduled deployments became available on Claude Platform on AWS. The developer can now evaluate moving the calendar job from the home-made cron trigger to a scheduled deployment without leaving the AWS offering. The platform name matters here: the announcement concerned Claude Platform on AWS, which Anthropic lists separately from Claude in Amazon Bedrock.